**App-behavior keys in a Claude Desktop managed profile**

App-behavior keys are the category of keys that a managed profile can set while the Enterprise Admin Console's settings still govern the device. A managed profile is a macOS configuration profile, a Windows registry policy, or the Linux `/etc/claude-desktop/managed-settings.json` file. If the profile sets only app-behavior keys, the console's settings apply on that device. The exception is the set of keys that Claude Desktop takes from the profile alone.